Claude Tag read-only mode does not exempt organization owners. For the kinds of change it covers, such as turning Claude on or off, both claude.ai and Slack refuse the attempt no matter which person makes it. The mode is an organization setting that supports managing Claude Tag through the Claude Tag API, which is in beta and limited to Claude Enterprise organizations.